The content-strategy skill in Anthropic's Small Business plugin gives Claude a recovery path for PayPal rate limiting. When `list_transactions` returns a 429 error, Claude waits 30 seconds and retries. If the call is still blocked, it offers the user a fallback: switch to QuickBooks or Square, or continue with partial data.

```
Call list_transactions → 429 error → Wait 30 seconds → Retry → If still blocked, offer fallback
```